A late-night radio show uses a segment-planning chat on Claude Opus 5.5. The conversation opens at 11 p.m. and runs past 1 a.m., and the system prompt template fills in the current date on each request.

That template puts the show's second half at risk. Claude Opus 5.5 has preserved thinking, so the Claude API runs a prefix check on returned thinking blocks. A block's prefix is `system`, `tools`, and every earlier message. At midnight the date in `system` rolls over, which changes the prefix of all thinking already in the conversation. The thinking becomes invalid, and the next request can fail. The append-only fix keeps the system prompt exactly as it was at 11 p.m., old date included, and states the new date in a message added at the end of the conversation. That message then remains in the history for later requests.